"I added the alias call to `conftest.py` and the mocks still don't fire," writes a contributor to an open-source chess commentary bot. The project fakes Claude's responses with `respx`.

The call is right and the location is wrong. The Anthropic Python SDK sends requests with `httpx2`, and `httpx2.alias_httpx()` makes `import httpx` resolve to `httpx2`, but it must run before anything imports `httpx`. The pytest plugins for `respx` and `pytest-httpx` import `httpx` ahead of `conftest.py`, so a call there is too late.

The contributor moves the call into a module of their own, for example `early_alias.py`:

```python
import httpx2

httpx2.alias_httpx()
```

Tests are then started with `-p` and the module's name, which loads that module first:

```bash
python -m pytest -p early_alias
```